`anthropic-version` and `anthropic-workspace-id` are the two optional headers accepted by the Claude API's List Skill Versions endpoint, `GET /v1/skills/{skill_id}/versions`. Each takes a string value. Example requests for this endpoint send the version header as `anthropic-version: 2026-10-21`, and the example for Claude Platform on AWS also sends `anthropic-workspace-id` with the value `$ANTHROPIC_AWS_WORKSPACE_ID`.